An analytics product turns customers' questions into SQL, and a harness compares every query's result with a known answer. The team runs all requests at the strongest setting because a minority of questions are difficult.

Because the outputs can be checked, Claude Platform's effort levels allow a two-pass pattern. Effort is chosen per request and exchanges cost for intelligence.

1. Run every task at `low` effort.
2. Pass the outputs through the tests or verifier.
3. Re-run only the failures at `high` effort.

In Anthropic's tests, this cost about 40% less than running everything at `high`, at the same pass rate. The figure is internal and directional, so the team should measure it on its own queries. The pattern depends on the check: it applies when tests or a verifier can identify the failures.